**Nine methods for a Zoom meeting listener on Windows**

Nine pure virtual methods have to be implemented by a meeting listener class, as the zoom-meeting-sdk-windows skill of the partner-built Zoom plugin states for the Zoom Meeting SDK for Windows. They are `onMeetingStatusChanged`, `onMeetingStatisticsWarningNotification`, `onMeetingParameterNotification`, `onSuspendParticipantsActivities`, `onAICompanionActiveChangeNotice`, `onMeetingTopicChanged`, `onMeetingFullToWatchLiveStream`, `onUserNetworkStatusChanged` and `onAppSignalPanelUpdated`. The ninth sits inside a Windows-only preprocessor block. The interface that declares this set is `IMeetingServiceEvent`.

```cpp
#if defined(WIN32)
    void onAppSignalPanelUpdated(IMeetingAppSignalHandler* pHandler) override {}
#endif
```